**Prose plus `@Image2`: a QuickDesign mistake**

`@Image2` often holds the product photo in QuickDesign prompts for nano-banana-2 and Seedance 2.0 R2V (reference-to-video), and the QuickDesign skill lists describing that same product in prose as a common mistake. Its advice is to pick one. Verbose prose dilutes the reference signal, so the reference image should do the work of showing the product while the written prompt is kept for action and setting.